**Q: I paid most of my contractors through PayPal and Stripe. Does the tax-season-organizer skill tell me to send every one of them a 1099-NEC?**

No, the skill lists that instruction as a bad pattern. According to its gotchas.md file, in Anthropic's small-business plugin, contractors paid via PayPal or Stripe may already receive a 1099-K from those platforms, so a 1099-NEC from your business could overlap with it.

The skill directs Claude to flag the overlap and defer to your accountant, who should confirm whether you also need to issue a 1099-NEC. Its sample wording gives the reason for deferring: "double-reporting is an issue some accountants handle differently."